**Two Claude Desktop releases that needed no policy edits**

Before approving any Claude Desktop update, Yusuf, an endpoint administrator at a retail chain, checks whether it brings new or changed keys for his MDM profiles and JSON configuration. In late December 2026, four versions landed in his queue, and he had to decide which ones to review.

Two of them made no managed configuration changes: v20.3155.2, released 2026-12-28, and v20.10192.1, released 2026-12-29. Neither gave him a key to add or adjust.

The other two deserved his time. Version 20.3155.1 (2026-12-24) added three keys, among them `skipApprovalsEnabled`, and changed others such as `allowedEgressHosts`. Version 20.10192.0 added seven keys, among them `deniedModels` and `managedProjects`. It came out on 2026-12-29, the same date as v20.10192.1, so the last digit tells the two apart.